**`fail-on-findings` in scan-plugins**

`fail-on-findings` is an input of the `scan-plugins` GitHub Action (anthropics/claude-plugins-community) that decides whether the policy review can fail the job. It defaults to `false`, which leaves the scan non-blocking. Setting it to `"true"` hard-blocks in two cases: when a plugin's verdict is `passes:false`, and when an entry could not be reviewed at all and is listed as "not assessed".

```yaml
        with:
          anthropic-api-key: ${{ secrets.ANTHROPIC_API_KEY }}
          fail-on-findings: "true"
```